**Protecting a clone from deletion between sessions**

An HTTPS clone in `--base-dir` can be deleted, untracked files and all, when a Claude Code self-hosted runner (public beta for Team and Enterprise plans) starts its next session, even if you supplied that clone. Four conditions combine to cause it: the runner is behind a self-hosted Agent Proxy, doesn't use `--use-anthropic-git-proxy`, runs at `--capacity 1`, and has `--drain-grace-sec` above the default `0`. The runner then reclones through the Agent Proxy. Sessions should therefore push before ending. A clone that must survive belongs outside the base directory, with its path given to the runner through `--repository-folder`.